**Pointing Claude at a picture on our CDN**

*A teammate insists the Claude API only takes raw image bytes. Our catalog photos are all online. Is he right?*

He is wrong for the Claude API. In the `image` content block of a Messages API request, set the source type to `url` where you would otherwise write `base64`, and reference the hosted image.

Two conditions apply. First, your organization's **Allow images and PDFs by URL** setting must be on. It starts out on, but an organization admin can turn it off in the Claude Console. Second, the platform matters: Amazon Bedrock and Claude Models on Google Cloud (Google managed) accept only base64-encoded sources, so on those two your teammate's rule does hold.